Batch S3 archive transcription is the scenario in the `scribe` skill of the partner-built Zoom plugin for Claude that applies Zoom Scribe's batch mode to call archives or media libraries already held in S3. According to the skill, its output commonly goes to four uses: compliance and audit logging, searchable webinar or podcast archives, bulk transcript backfills, and inputs for quality-assurance (QA) scoring.